Adjusting how thoroughly Claude works before it answers is possible outside Claude Chat and Claude Cowork. Claude Code offers the same effort setting, so a person who knows the control from those apps will find it there as well. In Claude Code, the command tied to it is `/effort`.